**Briefing for a team adopting a Fable or Mythos agent**

Our next agent will run on a Fable or Mythos model and will be set up in the Claude Console's builder for Claude Managed Agents. Four points describe the terms on which that is available.

**1. Seven models qualify from these two families.** Mythos has four: `claude-mythos-5-2`, `claude-mythos-5-1`, `claude-mythos-5` and `claude-mythos-preview`. Fable has three: `claude-fable-5-2`, `claude-fable-5-1` and `claude-fable-5`. The builder also supports Opus, Sonnet and Haiku models, which we are not considering for this agent.

**2. There are two platforms, and the feature is a beta on each.** Managed Agents can be used on the Claude API and on Claude Platform on AWS. The Console agent builder is in beta regardless of the model, so picking `claude-fable-5-2` over `claude-mythos-preview` does not change that status.

**3. One beta header is required.** Its value is:

```
managed-agents-2026-04-01
```

A beta header is how the platform gives access to experimental features and new model capabilities that are not yet part of the standard API.

**4. Data handling is set for Managed Agents as a whole.** An agent built in Console has the same status as the rest of the feature. HIPAA eligibility is absent for Managed Agents and all of its sub-features. Zero data retention (ZDR) is also unavailable, and the sole exception is self-hosted Managed Agents under Legacy ZDR.